# Amazon Bedrock Mantle as an inference provider for Claude Desktop on 3P

Claude Desktop on 3P is Claude Desktop configured to reach Claude models through a third-party inference provider. One of those providers is Amazon Bedrock Mantle, the Anthropic-native API surface of Amazon Bedrock. It is a separate choice from the standard Amazon Bedrock provider.

**Protocol and authentication.** Mantle speaks the Anthropic Messages API directly. It authenticates with a bearer token instead of the AWS SigV4 credential chain, so the device needs no AWS CLI, no named profile and no IAM Identity Center setup. The bearer token is also the only method that Mantle supports. In-app AWS sign-in and named profiles are not available for this provider, so an organization that needs per-user IAM Identity Center authentication should use the standard Amazon Bedrock provider.

**Network destination.** The app connects to `bedrock-mantle.<region>.api.aws`, or to the host in `inferenceBedrockBaseUrl` when that key is set. The in-app configuration window adds this host to its **Egress** section automatically. No FIPS endpoint variant exists for the `.api.aws` zone.

**Configuration keys.** Mantle reuses the `inferenceBedrock*` key names, but it reads only three of them:

- `inferenceBedrockRegion`
- `inferenceBedrockBearerToken`
- `inferenceBedrockBaseUrl`

The remaining keys in that family are ignored when Mantle is the provider: `inferenceBedrockProfile`, the `inferenceBedrockSso*` keys, `inferenceBedrockAwsDir`, `inferenceBedrockAwsCliPath` and `inferenceBedrockServiceTier`.